**How do refusals fit into a batch resume loop?**

*I'm designing one loop for Claude Message Batches: anything unfinished gets its token resubmitted in the next batch. I assumed refused requests ride along the same way.*

Refusals need their own path. With Resumable Messages (beta, header `resumption-2026-10-08`), a refusal inside a batch comes with no resumption token, so your loop has nothing to resubmit. Handle it as a retry of a refused batch request.

A second case runs the other way. A refusal on `/v1/messages` can return an `available_on_other_model` token, which is used to retry on another model. A batch doesn't accept that token, so send it to `/v1/messages`. Your batch loop should pick up the results whose `stop_details.resumption` has `type` `available`.